**Where phone calls and eligibility tests are recorded in a protocol**

A telephone contact with a participant, a test that determines eligibility, a test used to randomize or stratify participants, and a test that informs a decision to discontinue the study intervention (the drug, biologic or device) all have to appear in one place in a trial protocol, alongside the procedures of every study visit. Under the NIH/FDA clinical trial protocol template, that place is Section 1.3, the Schedule of Activities (SoA). The template is carried in the clinical-trial-protocol skill of Anthropic's anthropics/healthcare repository.